Two teams at a payments-terminal maker share a Go SDK whose module host is `go.example.com`, with its code stored on `git.example.com`. Their refactoring agent cannot fetch it.

In a Claude Managed Agents (beta) cloud environment with `limited` networking, a module from outside Anthropic's list of well-known public hosts takes two steps. First, allow the module's host and any other host that holds its code, here in Python:

```python
environment = client.beta.environments.create(
    name="terminal-refactor",
    config={
        "type": "cloud",
        "networking": {
            "type": "limited",
            "allowed_hosts": ["go.example.com", "git.example.com"],
            "allow_package_managers": True,
        },
    },
)
```

Second, in every session and ahead of the fetch, have the agent run:

```bash
go env -w GOPRIVATE=go.example.com
```

Several hosts are separated by commas. `GOPRIVATE` turns off verification against the checksum service `sum.golang.org`, so it belongs only on hosts the teams trust.